# Same chat, different prefix

An app trims an early message in a long `claude-sonnet-5-5` chat, then resends the history with Claude's later thinking blocks intact. The person and the session are unchanged, yet the Claude API answers with a 400 error calling a block "bound to a different conversation". Skipping or relocating a thinking block from the middle of the others produces the same rejection. All the API examined was what comes ahead of the block; who is talking and in which session is never compared. This preserved-thinking mechanism is called the prefix check.